**Starting one session without the agent's pin**

An agent saved with a pin in its model configuration can still be used for a single session that has a different pin or none at all. Supplying a `model` override at session creation sets or clears it for that session. After creation the opportunity is gone, since Claude Managed Agents (beta) does not allow mid-session changes to model configuration. The pin in question is `inference_geo`.